**We finished uninstalling self-hosted Claude Managed Agents from Kubernetes and the namespaces are gone, yet the disks are still there. Did I skip a step? Also, can I switch Argo CD sync back on now?**

Look at the reclaim policy of your storage class. When it's `Retain`, deleting the volumes doesn't delete the disks behind them. Those disks remain until you delete them yourself, so leftover disks are expected with that policy even after a complete uninstall.

As for Argo CD, leave automated sync off for this deployment. When a tool such as Argo CD manages your self-hosted Managed Agents install, an uninstall calls for turning off its automated sync permanently. It isn't a pause that you undo once the `cma` and `cma-server` namespaces have been deleted.